# Pairing session: "Where did that command actually run?"

Priya and Tom have self-hosted Claude Managed Agents running on a spare laptop with the Docker Compose stack, which is for development only. Tom shows her his agent file, `quickstart-agent.md`:

```markdown
---
name: Quickstart agent
model: claude-opus-5-6
tools:
  - type: agent_toolset_20260401
---

You are a helpful assistant.
```

**Tom:** I ran `ant apply --yes quickstart-agent.md` with the `ant` CLI, and the first thing on screen was a `404` with `could not determine the organization and workspace`. Should I start over?

**Priya:** Leave it. That warning is normal when `ant apply` talks to your own server. It prints first, and then the agent gets created.

**Tom:** What can this agent do?

**Priya:** It has the built-in tools, and with this file it may run them without asking your permission beforehand.

**Tom:** Then I want proof that its commands aren't running directly on this laptop.

**Priya:** You already started a session and kept its ID in `SESSION_ID`, so open the chat view.

```bash
ant beta:sessions connect "$SESSION_ID"
```

**Priya:** Now type this.

```text
Run `hostname` with the bash tool and tell me the output.
```

**Tom:** The reply gives a hostname beginning with `cma-sandbox-`. That isn't the laptop's name.

**Priya:** It's the name of the sandbox container that handled the command. Seeing that prefix confirms that the bash tool ran in a sandbox and not on your machine.

**Tom:** I need this terminal back. Does quitting end the session?

**Priya:** Ctrl+C only takes you out of the chat. The session carries on running.